To keep `helm upgrade` available for the self-hosted Claude Managed Agents server on Kubernetes, one line must be in the values file. The `cma-server` chart refuses upgrades without it, even a settings-only upgrade, although the initial install succeeds either way. The line sits at the top level of `cma-server-values.yaml` and carries the same version that tags the images. For images tagged `1.2.3`, it reads `release: 1.2.3`.